# Worked example: checking a roadmap summary for MCP Inspector V2

A developer who builds Model Context Protocol (MCP) tooling drafts this summary for her team:

> "The Inspector V2 Working Group has one deadline. The new web inspector will be finished and released at the end of Q1."

Comparing the draft with the working group's charter turns up two errors.

**Error 1: the number of deadlines.** The charter lists seven success criteria for Inspector V2, and they are distributed over three deadlines: end of Q1, end of Q2 and end of Q3.

**Error 2: completion confused with release.** The end-of-Q1 criterion for the Web Inspector UI, the browser-based inspector built on Mantine and TypeScript, asks for a complete UI whose "dumb" components are wired to real MCP and Inspector Core interfaces. Inspector Core is the shared-code architecture used by all Inspector front-ends. That criterion says nothing about publishing. Release has its own target at the end of Q2, when the new Inspector family is to be published and generally available. The family consists of the Web Inspector, the CLI Inspector (command line) and the TUI Inspector (terminal UI).

She rewrites the summary:

> "The Inspector V2 charter sets seven success criteria across the ends of Q1, Q2 and Q3. The Web UI, with 'dumb' components connected to real MCP and Inspector Core interfaces, is targeted for completion by the end of Q1. General availability of the Web, CLI and TUI Inspectors is targeted for the end of Q2."

The revision uses "targeted" because the criteria are goals set by the group.